Aisha, a nurse training for her first triathlon, has lost patience with entering interval sessions by hand. She copies each step from a generic plan, converts the efforts to her own levels, and sometimes gets it wrong before an early swim-and-run morning.

According to its listing in the Claude marketplace, the athletedata plugin removes that manual step. When a user asks for a single session or a full training plan, Claude builds structured workouts in the user's own zones and sends them straight to the watch, ready to start with one tap. The watches named for this are Garmin, COROS, Suunto and Apple Watch. Aisha wears a COROS, which is on that list. She asks Claude for a run session for the next morning, and the workout arrives on her watch with targets set in her own zones.